A backend developer joins a company whose Claude Enterprise organization has HIPAA enabled. He installs the Claude Desktop app and signs in, yet he can't use Claude Code there. Reinstalling changes nothing.

The likely cause is an organization setting. In Enterprise organizations that have HIPAA enabled, the **Desktop** toggle, which controls access to Claude Code in the desktop app, is off by default, and applying the HIPAA configuration can also turn it off. He should ask an Owner of the organization to turn it on in the admin settings console at https://claude.ai/admin-settings/claude-code.

**Cloud sessions** and **Remote Control** are off by default in these organizations too, and they carry an extra condition. With the HIPAA configuration applied, an Owner can turn those two on once the organization has the unified HIPAA configuration.